**The ignore rule for unknown claims in Managed Agents grants**

The rule for unknown claims in a workload authorization grant is short: ignore them. These grants are JWTs that Anthropic sends to an OAuth authorization server to identify an agent in Claude Managed Agents, and they are in beta and available by request. If the decoded payload holds a claim your server doesn't recognize, skip over it and run the usual checks on values such as `iss`, `aud`, `exp` and `jti`.